**Q: Did anyone on the Figma Make team try Claude on a personal project? I'm new to coding and curious what that looked like.**

Holly Li, product manager for Figma Make, did, and she described it in Anthropic's Figma case study. She said she had spent 30 hours teaching herself React to build her website. Using Claude, she then refactored and improved all of that code in a single day. Li added that the work went beyond cleanup: she was "adding features I'd always wanted but couldn't implement myself." The two figures, 30 hours and one day, come from her own account of the experience.